Access Transparency leaves several Claude products outside its coverage, so human access by Anthropic personnel to content from them does not generate `anthropic_access` events on the Compliance API Activity Feed. The products not covered include:

- Claude for Enterprise (claude.ai seats)
- Claude for Work
- the Playground in the Claude Console
- Claude Free, Pro, Max and Ultra

The last group consists of consumer plans, which are not eligible for Access Transparency.